A machine learning engineer asks Claude Code to tidy two files and gets "File is covered by a Read deny rule in your permission settings and cannot be edited" for both. On reflection she wants a config script changed, but a reference notebook should stay exactly as it is.

A `Read` deny rule makes Claude Code refuse Edit and Write calls on the paths it matches, and the right response depends on her intent for each file. For the script, she removes or narrows the `Read` deny rule, either in `/permissions` or in her settings. For the notebook, she keeps the rule and adds an `Edit` deny rule for the same path. That second rule matters because the NotebookEdit tool isn't covered by `Read` deny rules, and the `Edit` deny rule blocks it too.